# How to set up a daily metrics report with Claude Tag

A team that looks up the same numbers each morning can have Claude Tag, the `@Claude` assistant in Slack, post them automatically. One message creates the recurring report.

**Step 1: Confirm the channel's connections.** Metrics stored in a data warehouse (the database holding your analytics tables) can only be charted when the channel has a warehouse connection, for example to BigQuery or Snowflake. That connection is what runs the queries. Ask in the channel:

```text
@Claude what can you access from this channel?
```

If the warehouse is not among the channel's connections, an admin can add it.

**Step 2: Send the scheduling message.** Paste this in the channel where the metrics get discussed:

```text
@Claude every morning at 8, post yesterday's key metrics as a chart with a two-line summary of anything unusual.
```

The message states the time (every morning at 8), the content (yesterday's key metrics) and the format (a chart with a two-line summary).

**Step 3: Keep the format in the prompt.** When you adapt the message for your own team, leave the format stated. Spelling out a chart plus two lines keeps the post easy to scan, and stops it from growing from one day to the next.

**Step 4: Manage the report afterward.** The schedule is not permanent. Scheduled Claude Tag work, including this report, can be listed later and cancelled when the team no longer wants it.